"Data retention practices for Covered Models" is the Anthropic support article to follow when using Covered Models on Microsoft Foundry with 30-day retention. It is located at https://support.claude.com/en/articles/15425996-data-retention-practices-for-covered-models. Covered Models are the models that require 30-day data retention unless a customer qualifies for zero data retention with them. The Claude Console steps for these models are not the ones Foundry customers use.